**Why a Google Cloud client library fails in a self-hosted session**

Some Google Cloud client libraries communicate over gRPC, and so does the `grpc` telemetry export in Claude Code. In a self-hosted session whose requests are proxied, such clients fail, and switching to the library's REST transport, where one is available, is the way around it. WebSocket connections fail in the same setup when their destination is any host other than the Anthropic API. These protocol limits belong to the self-hosted Agent Proxy, which is in public beta.